**`CLAUDE_CODE_DISABLE_SHELL_HEAD_START` in Claude Code**

`CLAUDE_CODE_DISABLE_SHELL_HEAD_START` is a Claude Code variable that, set to `1`, switches off a speed-up introduced in version 2.1.327 (November 17, 2026). That release made the first Bash command of a session faster by allowing shell start-up files to run ahead of the command's approval. The start-up files may therefore run even when the command ends up being refused. To turn the early run off, set:

```
CLAUDE_CODE_DISABLE_SHELL_HEAD_START=1
```